**Q: I figured Renewal Watcher posts its alerts to Slack on its own once deployed. Is that how it works?**

No. The Renewal Watcher agent in anthropics/claude-for-legal never sends Slack messages itself. Its `alert-writer` worker, which produces the alert report, emits a `handoff_request`, and the orchestrator routes that request to a Slack send worker. The channel comes from the deploying team's playbook configuration, in the **House style → Renewal alerts** field, which the orchestrator reads. That field has to be set before the first scheduled run. If it is not, the template's README warns that the handoff will dead-letter.